Most Anthropic programs that an end customer's organization is approved for start applying to requests with a user profile's ID once the profile, which identifies that customer's traffic through a platform, is linked in the Verification Portal. One case needs an extra step from the end customer, repeated for every linked profile: opening the program's page in the portal and enabling access levels there. This is the Cyber Verification Program. Anthropic must also permit a given level for the platform, or that level doesn't apply.